Section 9, "Statistical Considerations", of the NIH/FDA protocol template in Anthropic's clinical-trial-protocol skill says its subsections should describe the protocol's statistical tests and analysis plans. They should indicate how the study will answer the most important questions with precision and a minimum of bias while remaining feasible. The template notes that many of the elements can be found in ICH Guidance for Industry E9, Statistical Principles for Clinical Trials, and in the CONSORT statement, which describes standards for improving the quality of reporting randomized controlled trials.